**An idle session needs an explanation**

Noticing that an agent has gone idle is only half of the task; the other half is finding out the reason. In Claude Managed Agents (beta), going idle is one of three session events that deserve an alert, alongside hitting the session's budget and terminating. Build all three alerts on webhooks, and add a look at the cause whenever the idle one fires.